A note on a plan sheet reading "by others" or "NIC" marks the boundary of a job's scope, and Claude is told to copy it verbatim into the proposal's not-included section. Quantities follow a separate rule: schedules and legends supply them, and measuring the drawing does not. If items have to be counted because no schedule exists, that fact is disclosed and the count is presented as an assumption. These drawing rules come from the proposal-builder skill in Anthropic's Small Business plugin.